**Repeat eval runs before trusting a score**

Repeated runs are a standing rule in Claude Academy's Introduction to Evals course: run every setup two or more times before you trust a score. A model can answer the same eval case differently from one run to the next. In the August 2026 Meridian demo, three typical cases that Claude Haiku 4.5 had failed on `schedule_status` passed on the rerun, though no prompt change touched that field's line.